"Quick one: why did signups dip last month?" Messages like this reach Wei, a data analyst, several times a week. None is quick. Each one means writing a query, making a chart, and then translating the result into words that a non-technical manager can use.

Answering an ad-hoc data question, meaning a one-off question outside regular reporting, is an example task for Claude Cowork. It returns three things: the query, the chart, and the plain-English answer. Those are the same pieces Wei assembles by hand. Cowork works by delegation, so Wei briefs Claude on the question and gives it context, then turns to other work. On returning, Wei can check the query and the chart before passing the plain-English answer to the manager who asked.